**Q: I'm going through some old Claude Code runs and trying to work out which Opus they used. How did the `opus` alias evolve up to Opus 5?**

Check both the Claude Code version and the provider. Before v2.1.154, `opus` resolved to Opus 4.7 on Claude Platform on AWS and to Opus 4.6 on Amazon Bedrock and Google Cloud's Agent Platform. In v2.1.154 it changed to Opus 4.8 on the Anthropic API. Claude Platform on AWS, Amazon Bedrock, and Agent Platform followed with Opus 4.8 in v2.1.207. Then v2.1.219 moved the alias to Opus 5 on all four of those providers together.